A chat bot at a grocery delivery company on Claude Enterprise posts employees' requests for more Claude usage into a managers' channel. Listing works, but the new "Approve" button does not, and the developer notices that the bot's key was created for reading only.

Every Spend Limits API endpoint requires an Enterprise Admin API key, and the scope needed follows the HTTP method:

| Method | Scope |
| --- | --- |
| `GET` | `read:spend_limits` |
| `POST`, `DELETE` | `write:spend_limits` |

Listing requests is a `GET`, while approving is `POST /v1/organizations/spend_limit_increase_requests/{id}/approve`. A bot that does both needs a key carrying both scopes. The organization's primary owner creates the key in claude.ai and selects its scopes, so the developer's next step is to ask that person for a key with read and write access.